Sandbox web access in Claude Desktop on third-party (3P) has to pass two independent boundaries, the agent egress allowlist and the corporate perimeter firewall. With public web pages open to Web Fetch, the firewall must admit the websites that Claude is meant to open. Where `$packageManagers` is used, the individual hosts appear in the **Egress** section of the in-app configuration window. The base set of hosts to allow on the firewall is the content of the `allowedEgressHosts` key.